A store with no Shopify or Wix connection can still get its product listings scored and rewritten: it supplies a product CSV export and receives a corrected CSV to import. Stores connected through Shopify or Wix have the changes applied directly instead, which works on Wix because of its full read/write site API, and the two platforms share the same scoring, ordering by revenue and per-batch approval gates. These are the paths of the catalog refresh, the bulk product pass in the `seo-ai-visibility` skill of Anthropic's Small Business plugin.